# Worked Example: What an Agent Can See on a Co-Browsed Loan Application

Customers abandon forms at high rates when the forms are complex, confusing, or leave them unsure about what they are entering. That is the problem stated in the Form Completion Assistant guide of the partner-built Zoom plugin, in Anthropic's knowledge-work-plugins repository. The guide's answer is the Zoom Cobrowse SDK, which combines real-time visual guidance with privacy masking, meaning that chosen fields are hidden from the support agent. It points readers to two related skills, Zoom Cobrowse SDK and Customer Support Co-Browsing.

One settings object controls both guidance and masking in the quick start:

```javascript
const settings = {
  allowAgentAnnotation: true,     // Agent can highlight fields
  allowCustomerAnnotation: false,
  piiMask: {
    maskType: "custom_input",
    maskCssSelectors: ".pii-mask"  // Hide sensitive fields
  }
};
```

Annotation is on for the agent, who can highlight fields, and off for the customer. An input is masked when it carries `class="pii-mask"`. Applying that rule to the sample's four steps gives the following:

1. **Personal Information.** First name, last name, email and phone carry no mask class.
2. **Identification.** The `ssn` and `dob` inputs are both masked.
3. **Financial Information.** Masking is partial: `income` and `employer` are visible, whereas `accountNumber` and `routingNumber` are hidden.
4. **Loan Request.** The requested amount and loan purpose carry no mask class.

Part of the third step shows the mix of visible and hidden inputs:

```html
<input name="income" type="number" placeholder="Annual Income">
<input name="employer" placeholder="Employer Name">

<input name="accountNumber" class="pii-mask" placeholder="Bank Account Number">
<small>🔒 This field is hidden from support agents</small>
```

The `<small>` note follows each of the four masked inputs, telling the customer that the agent cannot see that value.